Years of tooling at a logistics firm depend on the folder layout its route-planning agent uses for test runs. The team wants trend charts and side-by-side transcripts, but restructuring those folders would break other scripts.

The folders can stay as they are. The full report viewer from the `/claude-api hillclimb` workflow, `build-report.mjs`, normally reads the standard flow layout under `.claude/hillclimb/<flow>/`. For a run directory of a different shape, it accepts a small adapter, typically a few dozen lines long.

The team writes the adapter according to `shared/evals/report/SCHEMA.md` in the claude-api skill. It assembles `Turn[]` from the raw content blocks, computes `RepResult.perf` from `usage` and declares the metrics, and it is handed directly to `render()`. Adapters are a full-viewer feature, so the lite builder `build-report-lite.mjs` is not an option for this.